A freelance web developer built a newsletter signup form for a neighborhood bakery, and it is filling up with junk addresses submitted by scripts. He needs to slow the flood and check that addresses are valid on the server route that handles the form.

One skill in the Arcjet plugin for Claude, `add-request-protection`, describes this job. The marketplace listing says it adds security protection to a server-side route or endpoint, with rate limiting, bot detection, email validation and abuse prevention. Rate limiting caps how many requests get through, and email validation checks the submitted addresses. The skill is deprecated, though, and its entry says "Deprecated: use the `arcjet` skill instead." The developer turns to `arcjet`, its replacement in the same plugin, which lists HTTP routes among the things it protects and covers rate limiting, bot detection and email validation.